**No compute charge for a commodity-price helper**

Bakery owners ask a purchasing app to read a supplier's published flour prices and work out the cost per loaf. The developer plans to do the arithmetic in his own backend, believing that letting Claude run scripts would add a compute bill.

For this design it would not. On the Claude API, the code execution tool is free when the same request includes `web_search_20260209` or `web_fetch_20260209`, or a later version of either. Code execution calls then carry no charge beyond standard input and output token costs.

Since the app reads a known page, `web_fetch_20260209` fits, and web fetch itself has no additional charges beyond tokens. Choosing `web_search_20260209` also makes code execution free, though searches still cost $10 USD per 1,000. A request with neither tool falls back to billing by execution time.